A team building a language-tutoring chat app rewrites the tutor's standing instructions whenever a student moves up a level. Each rewrite makes the next reply slower and more expensive, even though the lesson history hasn't changed.

The cause is prompt caching on the Claude API, which reuses an already processed opening stretch of the prompt (the cached prefix) only while that stretch matches. The cache is layered `tools`, then `system`, then `messages`, so editing the top-level system prompt invalidates the system and message caches.

The fix is to keep the `tools` array and top-level system prompt exactly as in the first request. On a model that supports mid-conversation system messages, the app appends a message with `{"role": "system"}` to `messages` and puts the change there. Everything earlier still matches the cache. Claude Sonnet 5 does not offer these messages.